Meeting notes held in a C# variable can be sent to the Claude API as quotable material, separate from the question about them. The text goes to the constructor of `PlainTextSource` as an argument. Add a title and enable citations, and the result is a `DocumentBlockParam`, which the C# SDK accepts in the user message's block list next to a `TextBlockParam`.

```csharp
string notes = "The launch moved to Thursday. Priya owns the demo.";

var message = new UserMessageParam
{
    Content = new List<ContentBlockParam>
    {
        new DocumentBlockParam
        {
            Source = new PlainTextSource(notes),
            Title = "Meeting Notes",
            Citations = new CitationsConfigParam { Enabled = true },
        },
        new TextBlockParam { Text = "Who owns the demo?" },
    },
};
```